Before recommending an automation tool to her team, an operations lead at a startup asks one question: will colleagues who cannot code finish something on their first sitting, or give up halfway? Anthropic's case study on CodeWords, Agemo's chat-based workflow automation platform, reports a figure for that. The share of non-technical users who successfully built a workflow in a single session was 43% during the product's open beta and rose to 92%. The case study attributed the gain to two things together: Claude's intelligence and the surrounding context systems that CodeWords adds. The number concerns non-technical users specifically, which is the group that the operations lead is asking about.